A design review at a water-utility contractor has a blank line labeled "behavior when the checker is down." The developer sees three choices in the settings and assumes that all three are candidate answers.

Only two are. In Inference hooks, which let a Claude Enterprise organization hold prompts and tool calls for an AI security server's allow or deny verdict, the **Mode** dropdown under **Failure handling** offers:

* **Block the request:** fail closed. Inference stops when the server can't deliver a verdict.
* **Allow the request:** fail open. The request reaches the model uninspected while the server is unreachable or verdicts time out.
* **Shadow mode:** a rollout tool, in which verdicts come back but a deny blocks nothing. It is not a failure policy.

If unchecked prompts must never run, the line should read **Block the request**; if work must continue through an outage, **Allow the request**.